**Getting rid of a batch that is still running**

Suppose you submitted a Message Batch to the Claude API by mistake and it's still being processed. You can't delete it straight away, because deletion is available only after a batch has finished processing. The required order for an in-progress batch is cancel first, delete afterward. The cancel-first requirement applies to in-progress batches; one that has already finished processing can go directly to the Delete a Message Batch endpoint, `DELETE /v1/messages/batches/{message_batch_id}`.